**Q: I keep hearing about something called "monday CRM" in connection with Claude. What is it, exactly?**

It's a plugin listed in the Claude marketplace on claude.com. The plugin is named monday CRM, and its purpose is to let you run your monday CRM in plain language. You describe what you want done, and the plugin's skills, meaning the individual jobs it knows how to do, handle the work. The listing names jobs such as building a pipeline from scratch, auditing board health and turning meeting notes into deal updates. The marketplace page for the monday CRM plugin also links to the plugin's source and showed an install count of 247.